**Tool search for large custom tool servers (Claude Agent SDK)**

Tool search is the Claude Agent SDK feature that loads tools on demand: it defers loading a tool until Claude needs it. It is the feature to reach for once an in-process MCP server of custom tools, created with `create_sdk_mcp_server` in Python or `createSdkMcpServer` in TypeScript, grows to dozens of tools. Tool search is on by default, so an application that prints Claude's tool calls may see a `ToolSearch` call in its output at the point where Claude loads a deferred tool's schema.